**Nowhere to start bringing old chats over**

Coworkers told Priyanka, a paralegal, that she could pull her Claude for Government Web history into Claude Desktop, but she can't find the place to do it.

The feature lives on the **Import & export** page in **Settings** of Claude Desktop connected to Claude for Government. If that page is missing or says import is off, either the app is out of date or Anthropic has not yet enabled the import for her organization. She should update Claude Desktop to the latest version first. If that doesn't fix it, she contacts her administrator, who can ask Anthropic to enable it.

A related symptom is an import dialog that opens without a **Sign in to Claude for Government Web…** button. That points to Anthropic not having enabled the web app import for her organization, and her administrator can ask Anthropic to enable that too.